Deploying a tutoring-center attendance app, an operator pastes a long token straight into an environment variable. The Python login code then tries to open that token as if it were a file name.

`CLIENT_ASSERTION_FILE`, used in the Sign in with Claude (beta) examples, holds a path. It points to the file containing the client assertion, the short-lived JWT from your identity provider that the back end authenticates with. The fix is to set the variable to that file's path.

```python
import os
from pathlib import Path


def client_assertion() -> str:
    return Path(os.environ["CLIENT_ASSERTION_FILE"]).read_text().strip()
```

The function opens the file on every call because the file rotates. Call `client_assertion()` each time the JWT is needed instead of saving its result at startup. A public client has no assertion and omits this function.